If a local Model Context Protocol (MCP) server that wraps a single API starts connecting to hosts outside its usual few, investigate. The expected destinations for such a server form a short and predictable list, so deviations stand out. They matter because data that a server overcollects, or that an attacker gathers through it, is lost once it can leave the machine, and a local process normally faces no limit on outbound connections. This outbound access is called network egress.